Priya handles the budget for a small software company, and before a quarterly review she wants to see how her organization's spending on Claude rose and fell across the past few months, in dollars. She asks an engineer whether the Claude API can supply those figures.

It can. The beta organization analytics part of the Claude API includes a Cost Report endpoint called "Get Cost Over Time." It returns cost in USD over time across a date range, which matches what Priya needs for her review. The engineer would call it with an HTTP GET request:

```
GET /v1/organizations/analytics/cost_report
```

One caveat goes with it: Anthropic's Claude API documentation labels this endpoint "[Legacy]." The engineer passes that label along to Priya together with the path.